A vice president of quality wants to see, without opening each investigation, how far it has progressed and what is currently suspected. In the claude-for-manufacturing plugin, the `root-cause-capa` skill writes four investigation fields to the quality register record when it drafts the 8D, an investigation organized in numbered disciplines.

`eight_d_step` gives the last discipline drafted and is null until an 8D is drafted. `leading_cause` is one line naming the top-ranked candidate, labelled as a candidate and never as established. `supplier_caused` is true only when the supplier-caused flag was raised. `effectiveness_check_due` is set only when a date has been committed and is null until then.

```yaml
eight_d_step: "D5 drafted; D6 and D8 placeholders"
leading_cause: "Candidate: bar stock from heat H-4140-2291 out of straightness spec"
supplier_caused: true
```